# Two Kinds of Tool Declaration: Custom Tools and the Memory Tool

A tool is an operation that an agent built on the Claude API can call, and each one is declared in the request's `tools` list. Custom tools and the memory tool are declared differently.

A custom tool is one the developer designs. In Python it is a dict with three keys: `name`, `description`, and `input_schema`, which is a JSON Schema for the arguments.

```python
{
    "name": "search_files",
    "description": "Search document filenames and contents for a keyword. Returns matching paths with a short excerpt.",
    "input_schema": {
        "type": "object",
        "properties": {"query": {"type": "string", "description": "Search term"}},
        "required": ["query"],
    },
}
```

This definition comes from the research agent in the Claude Cookbook context engineering example (March 20, 2026). The agent has three such base tools. `search_files` looks for a keyword in filenames and contents and returns matching paths with a short excerpt, `read_file` returns the full content of a document given its path, and `record_finding` accepts a freeform finding. The loop that drives these tools can run with or without any context-management configuration.

The memory tool, which lets an agent keep notes in storage outside the context window, has a much shorter declaration. It consists of a type and a name, with neither a description nor an `input_schema`:

```python
MEMORY_TOOL_SPEC = {"type": "memory_20250818", "name": "memory"}
```

Although the developer writes no schema, memory calls still arrive with structured input. Each carries a `command` field, and the client implements the commands view, create, str_replace, insert, delete and rename. When the example logs a memory call, it takes the target from `path` and uses `old_path` if `path` is absent: `tool_input.get("path", tool_input.get("old_path", ""))`.